**My error handler parses the `messages.0.content.0` prefix to find the image that was too big. Will that work once we move from base64 to file IDs?**

It will break. On the Claude Messages API, only embedded base64 images get that positional prefix when `"oversized_image": "error"` (set in the block's `transformations` field) causes a rejection.

An image referenced by file ID or by URL is checked later, after its bytes have been fetched. The rejection text is otherwise the same, including the image's dimensions and the largest size that fits, but it begins without a position and so doesn't identify the failing block. If your handler depends on the prefix, keep the marked images embedded as base64.